**Q: Puzzling one. My customer's Claude Console shows our platform as Linked, yet every customer-paid request for them returns 403. What should I check first in our linked billing setup?**

Compare the user profile IDs. Linked billing (beta) requires the same profile ID to start the link and to make that customer's requests. If the request names a profile that has no link, it's refused with a 403 error, even when the customer's Console shows your platform as Linked.

A mix-up can also go unnoticed: a customer-paid request that names another of your customers' profiles is billed to that other customer. If the IDs do match, look elsewhere, because a 403 can also mean that Anthropic can't bill the customer for another reason.